**Troubleshooting: a plugin version shows "Didn’t pass the security scan"**

*Applies to plugins submitted to the Claude plugin directory through the developer portal at claude.ai/directory/manage.*

**Symptom.** On the plugin's page in the portal, the **Versions** tab shows **Didn’t pass the security scan**. It may name the category of the finding instead, for example **Sends data to an undisclosed destination**.

**What it means.** The security scan, which runs after submission, searches for behavior that the plugin doesn't disclose. A failure on the very first submission means rejection. A failure on a later version means that the version can't go live. Separately, a new version that the scan flags can be held for a reviewer.

**What to check.**

1. Compare the README with the code. Anything the plugin runs, sends, or fetches belongs in the README. For a finding about an undisclosed destination, look for data the plugin sends that the README never mentions.
2. Check the behavior against the Anthropic Software Directory Policy. That policy sets what a plugin is allowed to do, and describing a behavior in the README doesn't make it permitted.
3. Look at the form of the committed code. Compiled, packed, or minified files should give way to readable source, because code that the security scan can't read is held for a reviewer.

**Why it can appear on a plugin that passed before.** The scan runs on each new commit that the directory picks up from the branch or tag it follows, so an update is examined even when earlier versions passed.